**Style guide for Claude API cost reports**

These rules govern the ranked shortlist, the part of a report that lists cost levers (candidate changes such as caching or batching) in order of savings ceiling, the most each could save.

**Rule 1. The shortlist precedes the diffs.** Every lever that the token profile makes applicable is sized before code is edited, since the sizes are what order the list.

**Rule 2. Estimates never dress as measurements.** A reader must be able to tell from the entry itself which kind of number it is. The label `measured` and a dollar range are reserved for ceilings built on the usage and cost reports.

**Rule 3. A reported bill buys a percentage.** If the user says the bill is $5,000 a month and no usage and cost reports back it, the analysis is in the same tier as app-side `usage` logs.

- Wrong: "Saves $1,000 a month."
- Right: "Up to 20% of the current bill (~ $1,000 at your reported $5,000/mo)."

The percentage is the claim, and the parenthetical is the user's arithmetic.

**Rule 4. Code reading buys a bucket.** With neither reports, logs nor a bill total, no specific figure appears.

- Wrong: "Deferring the inlined manual cuts input by 35%."
- Right: "Deferring the inlined manual: largest." An order-of-magnitude band is also acceptable.

**Rule 5. Unavailable levers go under "skipped".** A feature on the first-party Claude API may be missing on Bedrock, Vertex, Foundry, Claude Platform on AWS, or Claude Models on Google Cloud (Anthropic managed). Support on the target platform is confirmed before sizing, and an unsupported lever is listed with its availability reason and left unranked.